An irrigation advisor for small farms asks Claude for watering schedules, and its Python developer wants those requests visible in his monitoring dashboards. He has started writing a wrapper function to place around every call.

The wrapper is unnecessary. The Anthropic SDK supports OpenTelemetry and emits a span, a trace record, for each request it sends. It picks up the tracer provider that the application registers, which is the OpenTelemetry object that creates spans and hands them to an exporter. A call like this one therefore stays exactly as written:

```python
message = client.messages.create(
    model="claude-opus-5-6",
    max_tokens=1024,
    messages=[{"role": "user", "content": "Hello, Claude"}],
)
```

Order is what he has to get right. The provider must be registered, in Python with `trace.set_tracer_provider(provider)`, ahead of the first SDK call that he wants traced.